Sofia supports a fintech company's agent platform. One morning her edits to its Claude API environments start failing with HTTP 403, yet the work that depends on those environments carries on normally. She suspects a bad request and starts rewriting it.

Before changing anything, she should read `error.details.error_code` in the response body. The Claude API's beta Update Environment method, `POST /v1/environments/{environment_id}`, returns HTTP 403 with the code `environment_update_disabled` when Anthropic has turned off updating environments for the organization. The restriction concerns her organization, so it does not point to a fault in the fields she sent.

It also explains why nothing else broke. Under `environment_update_disabled`, existing environments still work as they are, and what has been turned off is the ability to update them.